**SAP HANA CLI: A Database Plugin for Claude Code**

SAP HANA CLI is a plugin in the Claude marketplace, listed at claude.com/marketplace/plugins/sap-hana-cli. It integrates 150+ SAP HANA database tools directly into Claude Code, and it does so through the Model Context Protocol (MCP). Both kinds of SAP HANA deployment are supported: SAP HANA Cloud and on-premise databases.

The plugin is a wrapper around hana-cli, an open-source project. According to the marketplace listing, wrapping hana-cli gives the AI assistant full access to database administration and development commands without leaving the conversation.

The plugin's key capabilities fall into eight categories:

1. Schema exploration
2. Object inspection
3. Data tools
4. Performance monitoring
5. Security
6. Backup & recovery
7. System administration
8. Developer tools

The first two categories are easy to confuse, because both concern the structure of a database. Schema exploration produces lists: it enumerates tables, views, procedures, functions and schemas. Object inspection looks inside such objects, examining columns, view definitions and procedure parameters. A user who wants to know which views a database holds is doing schema exploration. A user who wants to read how one of those views is defined has moved on to object inspection. The same division applies to procedures, where exploration lists them and inspection examines their parameters.